Samir maintains a dashboard that shows a colored badge beside each member of a Claude organization. He coded badges for the three roles he happened to see in testing, and some people now appear with a blank space instead.

The Claude API's List Users endpoint, `GET /v1/organizations/users`, returns each member as an `OrganizationUser` whose `role` field has the type `OrganizationRole`. That field holds one of nine values: `admin`, `billing`, `claude_code_user`, `developer`, `managed`, `membership_admin`, `owner`, `primary_owner` or `user`. Samir adds a badge for all nine.

If he later adds a role dropdown that feeds the endpoint's `roles[]` filter, the choices depend on the organization type. Console and API organizations accept `user`, `developer`, `billing`, `admin` and `claude_code_user`, while Claude Enterprise organizations accept `user`, `owner`, `primary_owner`, `membership_admin` and `managed`.